Rafael has a job that cannot use the permission setting other Claude steps use, and it has been recorded as an exception. He now wonders if he may give it some different permission setting of his choosing.

He may not. In the GitHub repository anthropics/claude-agent-sdk-typescript, steps that run the Claude Code action normally pass `--permission-mode auto` in `claude_args`. A job that cannot meet this protection is added, with the reason, to the matching exemption table in `.github/scripts/check_workflow_hardening.py`. For auto permission mode, that table is `EXEMPT_FROM_AUTO_MODE`. The repository's `CLAUDE.md` states that a job in `EXEMPT_FROM_AUTO_MODE` "must set no permission mode at all." Being exempt from auto mode does not permit another value, so Rafael removes any `--permission-mode` option from the job's steps.